**Four PaidSync.ai skills compared by input and output**

Google Ads and Meta Ads Skills by PaidSync.ai, a plugin in the Claude marketplace, contains skills that expect different exports and return different results. An export here is a report taken out of an ad platform. The table compares four of the skills as the plugin's listing describes them.

| Skill | Exports it works from | What it produces |
|---|---|---|
| `ad-budget-pacing` | Month-to-date daily spend from Google Ads, Microsoft, Meta or LinkedIn | A projection of month-end spend against an agreed budget, with proposed budget moves |
| `ad-waste-finder` | Google Ads or Microsoft Advertising search terms; Meta or LinkedIn ads | Wasted ad money, ranked in dollars |
| `ads-drop-diagnosis` | Day-by-day or two-period data from Google Ads, Microsoft, Meta or LinkedIn | An explanation of why results dropped or cost per result rose |
| `agency-weekly-check` | A weekly manager account export and a disapproved ads export, plus the client targets sheet | A one-pass triage and ranking of every client account |

Daily data appears in two rows but serves different ends. The pacing skill looks ahead to where spend lands when the month closes, while the diagnosis skill accounts for a decline that has already happened and answers prompts such as "why did results drop" or "CPA went up" (CPA being a cost-per-result measure).

Ranking also appears twice. With `ad-waste-finder`, the thing ranked is waste, in response to a question like "where am I wasting money". With `agency-weekly-check`, the things ranked are client accounts, for an agency or anyone else running many ad accounts.